Shops on eno.vn may offer items, rentals, services or jobs, and each needs listings created, refusals fixed and sales marked. Importing or syncing a catalogue and reading views and leads are part of the same work, and the listings created this way go live. In the Eno.vn plugin for Claude Code, the skill that does all this is sell-on-eno.